# Design note: how HIPAA changes a Claude Desktop move to Claude Enterprise

This note covers organizations that need HIPAA and are moving Claude Desktop from a cloud provider to Claude Enterprise. Claude (third-party) refers to the app on the cloud provider.

**Sequence.** Make the organization HIPAA-ready before any user first signs in to Claude Enterprise.

**What stays behind.** A HIPAA-ready organization brings over no skills, plugins, plugin marketplaces, extensions, or local MCP servers. Its users open **Settings > Privacy > Import** and find neither instructions nor **Notes from Cowork** available to add.

**What is still copied.** Memory is an exception to plan for. If Anthropic has turned on the migration of memory for the organization, Claude copies the user's memory and project memory into Claude Enterprise on that same computer. Tasks running there can send those copied notes to Anthropic. The project's memory doesn't travel on to the user's Claude account afterward.

**What gets deleted.** With the HIPAA configuration applied, Claude Desktop removes migrated chats, tasks, and Code sessions once they have been inactive for more than `cleanupPeriodDays` days, which defaults to 30. Starring an item doesn't protect it, and users get no message. The inactivity clock starts at different points:

| Item | Inactive days count from |
|---|---|
| Chats and tasks | The migration |
| Code sessions | The last activity in Claude (third-party) |

Under the default, a Code session last used 45 days before the move is deleted at the first check after migration, whereas an equally old chat starts counting from zero. Only the Claude Enterprise copies are removed. The Claude (third-party) data on the computer is left untouched.